The following 400 `invalid_request_error` comes from server-side fallback, the Claude API beta that retries refused requests on another model:

```text
'{entry}' is not a valid fallback target for '{model}'. See this model's `allowed_fallback_models` on GET /v1/models/{model}.
```

It means that a `fallbacks` entry names a model outside the requested model's list, the requested model itself, or a model that you can't access. Replace the entry with one of the permitted fallback models.